Sommeliers testing a wine-pairing assistant asked to see why a bottle was chosen. The developer turned on reasoning summaries and copied the branch that prints the answer, but the copy reads the wrong property and the explanation never shows.

In a stream from the Claude API TypeScript SDK, thinking has its own delta type and its own field. It arrives in `content_block_delta` events where `event.delta.type` is `"thinking_delta"`, and the content is in `event.delta.thinking`. The `event.delta.text` field belongs to `"text_delta"`.

```typescript
for await (const event of stream) {
  if (
    event.type === "content_block_delta" &&
    event.delta.type === "thinking_delta"
  ) {
    process.stdout.write(event.delta.thinking);
  }
}
```

Here `stream` comes from `client.messages.stream(...)`. That request needs `thinking: { type: "adaptive", display: "summarized" }` on Fable 5/5.1/5.2, Mythos 5/5.1/5.2, Opus 4.7+ and Sonnet 5+, since thinking text is empty by default on those models.